**When exactly do we have to revoke our Tunnels API keys, and is it all of them or just the suspect one? Our Claude Enterprise MCP tunnel is a research preview tunnel that shows a Beta token.**

All of the active ones. For a research preview tunnel whose page shows a **Beta token** or says "Use connect tokens for this tunnel," the trigger is possible exposure of any of these:

- a Tunnels API key
- a cluster
- a host
- an Owner's account

An Owner goes to the **Tunnels** page in claude.ai, uses **Manage keys** under **Tunnels API**, and revokes each active key. More steps follow, in order: the compromised-tunnel procedure for a cluster, host or Owner's account, then the exposed-key steps if a key could be exposed.